**I'm going through the tool names in the MuuMuu Domain plugin. It looks like nameservers get their own tools, apart from the general ones for domains I own. Am I reading that properly?**

You are. GMO Pepabo's MuuMuu Domain plugin, which connects to the Muumuu Domain registration service, has five tools for managing owned domains and their nameservers. Three concern the domains themselves: `list-me-domains`, `get-me-domain` and `update-me-domain`. Two are specific to nameservers, the servers that answer DNS lookups for a domain: `get-me-domain-nameservers` and `update-me-domain-nameservers`. GMO Pepabo describes the plugin's management features as reviewing owned domains with their expiration dates, checking their details, viewing and updating nameservers, and turning auto-renewal on or off.